**A Claude Code hook fires every time despite its filter**

When a Claude Code hook runs on each occurrence of its event even though a filter was written for it, and nothing reports a problem, check whether that event can be filtered at all. Several events, including `TaskCreated`, `WorktreeCreate`, `TeammateIdle` and `MessageDisplay`, have no matcher support and always fire. A `matcher` field added to such an event is ignored silently.